**How to present and save a plan under the claude-for-legal study-plan skill**

In the Law Student plugin of Anthropic's claude-for-legal repository, the study-plan skill gives Claude a fixed order for finishing a plan: show it, ask about it, adjust it, and only then write it.

1. **Finish the schedule.** For an exam 4 or more weeks away (normal mode), give weak subjects about twice the hours of strong ones. For each day, set the subject, the method and the length, and leave slack for the student's actual life.

2. **Put the header first.** The opening line of the in-chat summary must be this text, copied verbatim from the plugin config's `## Outputs` section:

```
STUDY NOTES — NOT LEGAL ADVICE
```

   The same line opens any human-readable companion file, such as `study-plan.md`. It may not be omitted, rephrased or moved.

3. **Summarize in prose.** The student sees sentences, not raw YAML. The summary explains that the first two weeks are scheduled day by day, while later time is allocated by week and filled in as sessions are completed, so that the plan adapts to the student's real progress.

4. **Ask for a reaction.** The skill's wording is: "Does this feel right? Too ambitious? Too light? Missing a subject?"

5. **Adjust to the answer.**

6. **Write the file** to `~/.claude/plugins/config/claude-for-legal/law-student/study-plan.yaml`. It holds `plan_type`, `exam_date`, `jurisdiction`, `exam_format`, `created`, `last_updated`, `weeks_to_exam`, `hours_per_week`, `days_per_week`, `mode`, `phases`, `subjects`, `schedule` and `session_history`. The header stays out of the YAML, because that is a data file.